`bedrock-mantle` keeps a retention setting that is separate from the one on `bedrock-runtime`, Amazon Bedrock's other endpoint. This AWS CLI command therefore leaves `bedrock-mantle` unchanged:

```bash
aws bedrock put-account-data-retention --mode none --region us-east-1
```

To set `bedrock-mantle` for zero data retention (ZDR), send the request that AWS's data retention guide gives under "Set account-wide data retention in a specific Region", with the mode `none`. Do so only in accounts that have ZDR and after checking your models. Projects that have their own mode need changing too.